**Q: I've been through enough audits to care where every sentence in a document came from. I'd guess citations are a big part of why Bluenote relies on Claude. True?**

True. Anthropic's case study on Bluenote, which builds AI agents for life sciences organizations, calls Claude's citation capabilities crucial for regulatory documentation. Bluenote's CTO and Founder, Katsuya Noguchi, explained the need: "For medical and technical documentation, tracing content back to source data at a granular level is critical for quality control and audits." He also described what Claude contributes: "Claude allows us to deliver high quality, reliable outputs that can be traced back to sources for our clients."